A generalist investor comparing a bank, a retailer and a streaming business knows that each industry is judged by different numbers and wonders whether a standard one-pager can reflect that. The equity research tear sheet in the S&P Global plugin, from Anthropic's `anthropics/financial-services` repository, has a Key Operating Metrics block for this purpose.

It shows 2-3 sector-relevant KPIs (key performance indicators) if they are available from the data. The skill's examples are subscriber count, same-store sales and NIM (net interest margin). If nothing sector-specific is available, ROE (return on equity) and ROIC (return on invested capital) are computed from the financials already retrieved.

Key Operating Metrics is optional. It ranks eighth of nine parts in priority order, and the skill says to drop it if space is tight, so a crowded single page may not include it.